**Validating a plugin marketplace from Rust**

*Does the Anthropic Rust SDK have a check for plugin marketplaces? One of ours is an archive and another is a repository.*

Yes, and each form has its own method on `client.organization().plugin_marketplaces()`. For the archive, call `validate_archive(PluginMarketplaceValidateArchiveParams)`, which sends `POST /v1/organizations/plugin_marketplaces/validate_archive`. For the repository, call `validate_repository(PluginMarketplaceValidateRepositoryParams)`, which sends `POST /v1/organizations/plugin_marketplaces/validate_repository`.

Awaiting either call returns the same type, `PluginMarketplaceValidationReport`, so one Rust function that takes that type can process the results of both. The parameter types are distinct, one per method. Neither validation path contains a `{marketplace_id}` segment, unlike the paths for `retrieve` and `update` on the same resource.